**Q: What does `compact-2026-09-04` switch on? It's in a Claude Fable 5.2 request in a repo I inherited.**

That beta header enables compaction on demand. With it, your integration decides when older turns of the conversation are replaced with a summary.

The likely reason it's there is the prefix check. On Claude Fable 5.2, a request gets a 400 error if anything before a thinking block (the `system` prompt, the `tools`, or an earlier message) has changed since the model produced that block. Code therefore has to keep the history append-only, and compaction on demand is one of the features that help with that. It's in beta, so check model and platform availability for your deployment.